**Code review: a Python script that clears a project tag before changing it**

This snippet was submitted to move a claude.ai project to another cost center through the Admin API. It uses project tags, the key-and-value labels that Claude Enterprise reports group spend by (beta for eligible organizations, `ce-project-tags-2026-10-09`).

```python
client = anthropic.Anthropic()
project_id = "claude_proj_01KGp4eZNug9ri4kE35RSppq"

client.beta.organization.apps.projects.tags.update(
    project_id, tags={"cost_code": None}
)
client.beta.organization.apps.projects.tags.update(
    project_id, tags={"cost_code": "CC-2075", "team": "research"}
)
```

**Drop the first call.** Passing `None` (JSON `null`) for a tag key removes that tag and returns the tags left on the project. Any usage between the two calls has no `cost_code`, and it remains untagged in reports even once the second call succeeds. There is a further risk: a removed tag cannot be set again if its tag key or its value is archived.

**Leave `team` out.** An update touches only the tags named in it, so the existing `team` value survives without being resent. Naming extra tags also widens the ways to fail, because the API changes nothing when it refuses any single tag in the request.

**Read before writing.** The `retrieve` call shows the project's current tags in the same form that an update returns, with `tags` equal to `{}` when there are none.

Suggested version:

```python
before = client.beta.organization.apps.projects.tags.retrieve(project_id)
print(before.tags)

after = client.beta.organization.apps.projects.tags.update(
    project_id, tags={"cost_code": "CC-2075"}
)
print(after.tags)
```